**A busy agent with a call still pending**

An agent may keep working on other things while one of its calls sits unconfirmed, and an approved call may begin ahead of an earlier one that has no answer yet. In that kind of Claude Managed Agents (beta) session, a client can't count on seeing `session.status_idle`. It should take the ID from the call's own tool-use event and send its confirmation when that event shows up. This behavior belongs to sessions with async tools.